A laundromat franchise has a machine-status server connected to Claude and is adding one for detergent orders. The developer looks for a way to give the new server its own private block of TLS and address options.

Proxy settings on a Claude Enterprise MCP (Model Context Protocol) tunnel are shared by all routes, the name-to-server mappings, so an edit for detergent orders also applies to machine status. Keep whatever the existing servers need.

Make changes under `gateway.config` in chart values, or in `config/mcp-proxy.yaml` on Docker Compose. Read each dot in a setting name as a nested key, and reuse any `upstream` key that's already present. In chart values, `upstream.tls.include_system_cas` becomes:

```yaml
gateway:
  config:
    upstream:
      tls:
        include_system_cas: true
```

Take care with `upstream.allowed_ips`, which replaces the default ranges, and with the `upstream.tls.ca_file` bundle, whose existing certificate authorities must stay.